**Usage-based Claude Enterprise plan**

The usage-based Enterprise plan for Claude has no specific usage limits. An organization on this plan is charged based on consumption instead, and that consumption can be tracked in Settings > Usage (claude.ai/settings/usage). It differs from the seat-based Enterprise plan, where the same settings page shows progress bars for five-hour session and weekly usage limits.